Saving or processing a participant's raw video frames with the Zoom Video SDK for Linux takes two pieces of code. One runs inside the `onUserJoin` or `onUserVideoStatusChanged` callback, where you get the pipe from `user->GetVideoPipe()` and subscribe at a chosen resolution, for example `ZoomVideoSDKResolution_720P`. The other is the object handed to `subscribe`, which receives each `YUVRawDataI420*` frame in `onRawDataFrameReceived`. That object's class implements `IZoomVideoSDKRawDataPipeDelegate`.

```cpp
class VideoCapture : public IZoomVideoSDKRawDataPipeDelegate {
    void onRawDataFrameReceived(YUVRawDataI420* data) override {
        // Save to file or process
    }
};

// In onUserJoin or onUserVideoStatusChanged
user->GetVideoPipe()->subscribe(ZoomVideoSDKResolution_720P, new VideoCapture());
```